`GET /v1/organizations/claude_code/managed_settings/rbac_group_default` is the Claude API endpoint named Get RBAC Group Default Claude Code Managed Settings. A call to it retrieves the default Claude Code managed settings of an organization. The endpoint belongs to the Claude Code Managed Settings API, which is in beta, and only Claude Enterprise organizations can use that API.